**Q: "Hosted on Azure" means Claude runs inside our own Azure tenant, correct?**

Incorrect. A Claude deployment in Microsoft Foundry that is Hosted on Azure runs inference in an Anthropic-operated service on Azure infrastructure, not in your Azure tenant. Anthropic processes the prompts and completions on Azure infrastructure and stores retained content there. Retained content includes content that Anthropic's safety systems have flagged for Anthropic to review.

So if Claude Desktop on third-party (3P) mode points at such a deployment, the name tells you whose infrastructure is used, while the operator is still Anthropic. Operational data with no prompts or completions in it is handled differently and is stored on Anthropic's systems outside Azure.